When the same question keeps arriving, when customers should be told about a known issue, when a workaround needs publishing, or when a ticket's resolution deserves documenting so customers can help themselves, a knowledge base article is called for. Those four situations are the intended triggers for `/kb-article`, the article-drafting skill in the customer-support plugin from Anthropic's knowledge-work-plugins repository.